An IT administrator's remote MCP tool installs a software version on 12 door tablets, about a minute each. Because colleagues use the Claude app on the web, where a call to a remote MCP server is limited to four minutes in total, she made the tool stop after three tablets. It currently returns just "OK", which says nothing about the other nine.

When a tool returns early to fit the Claude app's limit, its result should tell Claude what work remains. A better return value for `install_on_tablets` is:

```plaintext
Three of 12 tablets have the new version. Call this tool again to continue.
```

That text states how far the job got and what Claude should do next. The same four-minute limit applies in the desktop app. The tool also has to skip those three tablets when Claude calls it again.